After a bad deploy, a staffing agency's sync worker erased its entire list of Claude chat IDs in minutes. An environment variable holding the key was empty, every call returned 404, and the worker treated each one as "deleted upstream".

Claude's Compliance API uses 404 for different situations, and the message separates them. A message that names a resource or resource type means the ID in the path does not exist or was already deleted. A bare `Not found` means the request did not authenticate or the path does not exist, and any endpoint can send it, list endpoints included.

The worker should halt on a bare `Not found` and check the `x-api-key` header and the path. It should not drop IDs for that response. The Security posture endpoint is an exception: a bare `Not found` there does not mean that authentication failed.